A ticketing company has a Python script that reads its organization-wide Claude throughput ceilings. The Java and Go teams want the same data in their services and can't find the matching property by copying the Python spelling.

The feature is the Rate Limits API, which needs Claude Admin API credentials. Python exposes it as `client.organization.rate_limits` for the organization and `client.organization.workspaces.rate_limits` for workspaces. Each Anthropic SDK spells the organization-level accessor in its own style:

| SDK language | Organization-level accessor |
|---|---|
| Python | `client.organization.rate_limits` |
| TypeScript | `client.organization.rateLimits` |
| C#, Go | `client.Organization.RateLimits` |
| Java | `client.organization().rateLimits()` |
| PHP | `$client->organization->rateLimits` |
| Rust | `client.organization().rate_limits()` |

The Java team therefore uses method calls, `client.organization().rateLimits()`, while the Go team uses the capitalized `client.Organization.RateLimits`.